FactSet AI-Ready Data, listed in the Claude marketplace, connects Claude to FactSet's financial data and analytics and names 24 tools in total. Nine of those tools are `FactSet_EntityReference`, `FactSet_People`, `FactSet_CalendarEvents`, `FactSet_SupplyChain`, `FactSet_GeoRev`, `FactSet_RBICS`, `FactSet_QFL`, `FactSet_TermsConditions` and `FactSet_UnstructuredContent`. Users add the listing to Claude through its "Add to Claude" button.